**What does the `Param` in names like `ToolUnionParam` signal? Are these general-purpose models that I can read and write like any other struct?**

They are one-directional. In the Anthropic Go SDK, a type with `Param` in its name, such as `MessageNewParams` or `ToolUnionParam`, describes a request that you send to the Claude API, and it is designed for outgoing use only. Encoding such a type to JSON works correctly. Going the other way and back is where it falls short: round-trip deserialization, meaning unmarshaling JSON into the struct and then marshaling it again, is not fully supported. Some values can disappear along the way, and the SDK returns no error when that happens, so a clean `err` doesn't show that the JSON survived intact.